**New pods that aren't Ready in a Claude Enterprise MCP tunnel**

Not Ready, for the new pods of a Claude Enterprise MCP tunnel on Kubernetes, means they haven't connected to Anthropic and the rollout has stalled. The old pods that remain are a temporary cover: they serve only until they restart. Find what stalled the rollout and correct it immediately instead of leaving the tunnel on those pods.